**Q: Our finance lead keeps asking for screenshots of the Usage and Cost pages in the Claude Console. Does Anthropic offer that same information in a form a script can read?**

Yes, through the Usage and Cost Analytics API, which is in beta. It returns your organization's historical token usage and cost, and for a Claude Console organization the figures are similar to those on the Console's Usage and Cost pages. You decide how the numbers get split: per model, per workspace, per API key, or per user or service account that made the requests, among other dimensions. Claude Enterprise organizations can query it too, so it isn't limited to Console customers.